Protocol contributor Yusuf thinks agents should be able to download a whole instruction folder as one compressed bundle over MCP (Model Context Protocol), and he is drafting a proposal. SEP-2640, the MCP Skills Extension (created 2026-04-23), removed skill archives during review and states what to settle first if they are reconsidered. One question is how to bound the host's unpacking risk, perhaps through a restricted profile with no symlinks, no non-regular entries and a declared uncompressed size. The other is how to keep an archive strictly an optimization, never the sole way to retrieve a skill. A further requirement now applies: an archive would have to unpack to exactly the file set enumerated in the skill entry's `resources`, the set of each file's `uri` and `digest`. Yusuf's draft should address all three points.